**Trust level of a late result**

A late result on the Claude API has the same standing as any other tool output: untrusted. The term refers to a `tool_result` block sent for an async tool call after the call's first result. Such a block may repeat the job ID from the running result, which can help Claude tell which call the output belongs to. Repeating the ID leaves the block's nature unchanged, so the application still handles its content as untrusted.